**Telling activity records apart**

A single response from the Claude Compliance API activity feed can mix many kinds of events, such as an account deletion and an abuse decision, each with its own extra fields. Code that consumes `GET /v1/compliance/activities` works out what it is looking at by reading one field first: `type`, present on each element of the `data` array. That value, for example `account_deleted`, identifies the activity and determines which further fields to expect.